Three hardcoded label names, `agent-building`, `agent-complete` and `tests-failed`, were not flagged for change in the workflow audit of Anthropic's archived riv2025-long-horizon-coding-agent-demo repository. LEARNINGS.md treats them as intentional constants that do not depend on the deployment. The approver list in the same workflow is supplied from outside the file, as comma-separated GitHub usernames (the example is `githubuser1,githubuser2`) held in `${{ vars.AUTHORIZED_APPROVERS }}`. The job that reads it is `poll-and-trigger` in `issue-poller.yml`.